A backend developer at a logistics firm is about to send her first fix to the library her team uses to call Claude from .NET. Before opening files, she wants to know whether people wrote the code by hand or a tool produced it.

Both are true of the GitHub repository anthropics/anthropic-sdk-csharp, which holds the official C#/.NET SDK for the Claude API. Its CLAUDE.md, a guide for human and AI contributors, explains that much of the SDK is generated from the OpenAPI spec, the description of the API. Four kinds of hand-written code are layered on top of that generated base: helpers, adapters, credentials and platform clients. As she reads the repository, she can expect to meet generated code in much of it and hand-written code in those layers.